**Why a faster request is not yet a win on the Claude API**

A developer shortens a prompt, times one Claude API request, and sees the seconds drop. That result shows speed only: the measurement carries no information about the quality of the output. Declaring success takes a second piece of evidence, that quality held on this workload, and that evidence comes from passing the project's eval, its test set for answer quality.